A fund controller's closing process at the end of each month stretches over many hours. She asks her engineering colleagues whether an agent could be launched from code to work through the reconciliation.

Anthropic's guide "Claude for the financial industry" says financial services firms use Claude Managed Agents to run agents programmatically, and its example is close to hers: a Valuation Reviewer agent handling month-end reconciliation across a multi-hour close. Claude Managed Agents is Anthropic's suite of composable APIs for cloud-hosted agents, in which the firm builds the agent and Anthropic runs it as a cloud service.

Long-running sessions are part of the built-in scaffolding, alongside scoped permissions, managed credential vaults and full execution tracing. The guide's sample task is "Deploy our Valuation Reviewer agent as a managed service with scoped permissions and audit tracing."